While writing a Java tool that drafts museum audio-guide scripts with Claude, a developer needs a content block for a message. Having used `MessageCreateParams.builder()` all morning, she looks for a builder on `ContentBlockParam`, finds none, and finds no `toBuilder()` either.

`ContentBlockParam` is a union class, a type that holds one of several variants. The Anthropic Java SDK treats unions differently from most request and response classes: a union has no builder and no `toBuilder()` method. It is created by calling one of the static methods on the class itself. For the content block, `ContentBlockParam.ofText()` is such a method.

So the builder habit applies to classes like `MessageCreateParams`, and the static-method route applies whenever the class in hand is a union. Enum-like classes such as `Model` are the other group that lacks builders, and they rely on constants and `of()`.